A developer testing a Claude-powered iOS or macOS app in the Simulator should use an API key to reach the Claude API. Attestation can't happen there, and the same is true on hardware without a Secure Enclave. Only a physical device can complete App Attest, the method that the beta Claude for Foundation Models Swift package uses to prove an installation is genuine.